Anthropic's checkpoint block for Opus executors is a conditional system prompt addition that increases calls to the advisor tool, the beta feature through which the model doing a task consults a higher-intelligence model. Do not add it as a default. An Opus model in the executor role, `claude-opus-4-6` for example, typically calls the advisor at an appropriate rate with no additional prompting. The block belongs in your prompt only after you have observed Opus skipping the advisor on tasks where a consult would have helped.